During online fitness classes, instructors sometimes switch off typed messages so that people concentrate on the workout, yet the message box in Mateo's web app still looks usable afterwards. The app has to hear about the host's decision. The Zoom Video SDK for Web fires `chat-privilege-change` when the host changes the chat privilege, the setting that governs chatting in the session. The new setting arrives in the payload's `chatPrivilege` field, with values such as `ChatPrivilege.All`, `ChatPrivilege.NoOne` and `ChatPrivilege.EveryonePublicly`. The Zoom plugin for Claude shows this handler in its event-handling guide:

```javascript
client.on('chat-privilege-change', (payload) => {
  const { chatPrivilege } = payload;
  // ChatPrivilege.All, ChatPrivilege.NoOne, ChatPrivilege.EveryonePublicly
  updateChatUI(chatPrivilege);
});
```

Mateo puts his interface changes in `updateChatUI`, which receives the current privilege each time the host changes it.